**Q: Both our custodian and our portfolio platform report balances. How does `/pre-meeting` keep the document from showing two sets of numbers?**

It splits the custodian's schema, the list of fields to read, into two groups. Part of what a custodian reports overlaps with the portfolio platform, so the `/pre-meeting` skill in Claude for Financial Advisors defines a shared group and a custodian-only group. For the shared group, Claude asks the advisor once which system is the book of record, and the shared figures come only from the system named. The skill's stated purpose is that one system's balances and holdings never sit beside the other's. The book-of-record question applies to the shared group only.